**Can my Claude Code usage show up under a particular claude.ai Project in our reports?**

*My manager wants to see which Project my coding usage belongs to when she looks at the organization's usage reports. Is there some way to label it?*

Claude Code has a setting for that called `attributionProject`. When you set it, your organization's usage reports group your Claude Code usage under the claude.ai Project you name.

Check three prerequisites first. You need Claude Code v2.1.305 or later. Your organization has to be on a Claude Enterprise plan, because reporting usage by Project depends on it. And the organization must also be eligible for Project tags, which you can read about at https://support.claude.com/en/articles/18251257-track-spend-by-cost-code-with-project-tags.